**New to this API. I want recently changed remote sessions, so I'm using `order_by=updated_at` on the list call. Any catch?**

There is one: that ordering has a lower rate limit of its own. A Compliance API remote session list request with `order_by=updated_at` first has to pass the shared limit (600 requests per minute per parent organization), and once through, it also counts against the lower limit for that order. The `anthropic-ratelimit-requests-*` headers on the response may refer to either of those two. They describe the one that refused the request or, if neither refused it, the one with fewer requests left. Don't assume those numbers always track the shared budget. The remote session endpoints' second request budget applies as well.